A live-sports commentary app keeps its Claude request settings in one shared C# class. One field in that class fits the regular match-summary requests, but it has the wrong type for the experimental requests that go to the beta endpoint, even though the type name looks right.

The field is declared as `Speed`, and the Anthropic C# SDK has two types with that name. `Anthropic.Models.Messages.Speed` goes with calls made through `client.Messages.*`. `Anthropic.Models.Beta.Messages.Speed` goes with calls made through `client.Beta.Messages.*`. `MessageCreateParams`, the request class, is duplicated across the same two namespaces.

The settings class can hold one field per client path, with aliases to tell the types apart:

```csharp
using StandardSpeed = Anthropic.Models.Messages.Speed;  // client.Messages.*
using BetaSpeed = Anthropic.Models.Beta.Messages.Speed; // client.Beta.Messages.*
```